**Q: So if someone keeps skipping doses, does a protocol from Anthropic's clinical-trial-protocol skill just remove them from the study straight away? That's what I assumed.**

No, the response is stepwise. For protocol Section 6.5, Study Intervention Compliance, the skill in the anthropics/healthcare GitHub repository specifies that the investigator first discusses the non-compliance with the participant, assesses the barriers to compliance, and provides education and support. Only if non-compliance is persistent is study discontinuation considered, following protocol Section 7 on discontinuation and withdrawal, and the skill's verb is "consider," so removal is not automatic. Alongside this, compliance is recorded at each visit, reviewed with the participant at visits, and the reasons for any non-compliance are documented.